Domain assistants and company-data assistants are non-promptable on Claude Platform only when three conditions all hold: the assistant answers solely from sources the developer controls, checks each reply against them, and declines everything else. The product is promptable if end customers can ask in their own words and get Claude's answers as written. That remains true even when the assistant covers one field or only the end customer's company documents. These two classifications for offerings turn on what end customers can do.